A task budget in the Claude API is visible to the model, and the model paces itself to it. The feature is used with a beta header and has a list of supported models, so the target model should be checked against that list first. What a task budget counts, and what happens once it runs out, are explained at `https://platform.claude.com/docs/en/build-with-claude/task-budgets.md` along with the header and the model list.